**Q: Surely turning on automatic model routing in Claude Enterprise cuts the bill. Didn't Anthropic's own tests show savings?**

They did not show overall savings. In Anthropic's testing, reported on December 14, 2026, Auto was roughly cost neutral overall, though results varied by organization. Auto is the Claude Enterprise model router that chooses among Claude Haiku 5.5, Sonnet 5.5 and Opus 5.5 for each new chat. Organizations that had previously defaulted to smaller models, like Sonnet or Haiku, tended to pay slightly more after enabling it. Anthropic says the effect on cost depends on an organization's mix of work and the models it uses today.